A privacy counsel reviewing an AI-drafted memo spots "Art. 22(1)" in the reasoning. It looks authoritative, and she cannot tell whether it was looked up or invented.

The use-case-triage skill in Anthropic's claude-for-legal ai-governance-legal plugin, which classifies proposed AI uses, is written to prevent that. Triage typically stays high-level, but when a classification depends on citing a regulation, statute, rule, directive, standard or guidance, the skill requires Claude to tag the citation. A tag is a bracketed label, such as `[verify-pinpoint]` or `[registry]`, attached to the cite.

No untagged regulatory citation may appear in the triage reasoning, the red-line explanation or the conditions list. The skill's stated reason is that a triage saying "Art. 22(1)" without a tag is exactly where a fabricated pinpoint (a cite to a specific article or paragraph) slips past the reader.